A planetarium has a Python object that talks to its show-scheduling desktop over VNC. The developer needs to hand it to Claude and shut it down without cutting off an action in progress.

The beta computer toolset in Claude's Python SDK does this through a driver subclass that wraps your own control layer, whether a VNC client or `xdotool`:

```python
from anthropic.tools.computer import (
    BetaAbstractComputerToolset20260801,
    BetaToolsetCallContext,
)
from anthropic.types.beta import BetaComputerKeyInput


class MyDesktop(BetaAbstractComputerToolset20260801):
    def __init__(self, display, **options):
        super().__init__(**options)
        self.display = display

    def key(self, context: BetaToolsetCallContext, input: BetaComputerKeyInput) -> None:
        self.display.press(input.text, input.repeat or 1)

    def close(self) -> None:
        super().close()
        self.display.close()
```

`display` is the wrapper. Calling `super().close()` before closing it ensures no call is still using the desktop. The base class, `BetaToolsetCallContext`, and result types live in `anthropic.tools.computer`, while input types live in `anthropic.types.beta`. Implementing `key` means passing a `confirm` callable or turning the tool off with `configs`.